**Code review: summing output tokens per actor from the Claude Code Usage Report**

The Python function below processes `data`, the list of records returned by the Claude API's beta endpoint `GET /v1/organizations/usage_report/claude_code`.

```python
def output_tokens(data):
    totals = {}
    for row in data:
        name = row["actor"]["email_address"]
        totals[name] = row["model_breakdown"][0]["tokens"]["output"]
    return totals
```

**Comment 1: not every actor has an email address.** The `actor` field is either a user or an API key. A user has `type` equal to `"user_actor"` and carries `email_address`. An API key has `type` equal to `"api_actor"` and carries `api_key_name` instead. The function fails on the first API key record, so it needs to branch on `type`.

**Comment 2: the assignment overwrites earlier rows.** Remote Claude Code sessions, such as Claude Code on the web, and local sessions are reported in separate rows, distinguished by the boolean `is_remote`. If a developer worked both ways, the second row replaces the first. The totals must accumulate.

**Comment 3: index `[0]` drops models.** `model_breakdown` is an array that splits token usage and cost by model. Every entry has `model`, `estimated_cost` and a `tokens` object with `input`, `output`, `cache_creation` and `cache_read`. Reading only the first entry ignores every other model used that day.

The revised version addresses all three comments:

```python
def output_tokens(data):
    totals = {}
    for row in data:
        actor = row["actor"]
        if actor["type"] == "user_actor":
            name = actor["email_address"]
        else:
            name = actor["api_key_name"]
        used = sum(m["tokens"]["output"] for m in row["model_breakdown"])
        totals[name] = totals.get(name, 0) + used
    return totals
```

A dashboard that wants remote and local figures side by side can key the dictionary on `(name, row["is_remote"])`.